**Q: New to this. If Claude Code compacts while something is running in the background, does it get killed? Or will Claude forget about it and launch a second copy?**

The work is not killed, and Claude Code guards against the second copy. Compaction summarizes the conversation history so that it fits the context window, but background commands and background subagents keep running through it. A subagent is a helper that works in its own separate context window. After compaction, Claude Code reminds Claude which background commands and subagents are still running, so that Claude doesn't start a duplicate. You don't need to restart them because the session compacted.